**Briefing for reviewers of a protocol drafted with the clinical-trial-protocol skill**

**Status of the draft.** The clinical-trial-protocol skill, in Anthropic's anthropics/healthcare GitHub repository, produces preliminary trial protocols. The notes in its example metadata file mark the protocol as a DRAFT for planning purposes. They state that it still requires biostatistician review, clinical expert review, IRB (Institutional Review Board) approval and FDA feedback.

**Two metadata fields to check.** In that example, `enrollment_target` comes from the sample size calculation's `adjusted_n_total`, and `regulatory_pathway` is IDE (Investigational Device Exemption) or IND (Investigational New Drug).

**Terms for the biostatistician.** The skill's example abbreviation list defines ANCOVA as Analysis of Covariance and MMRM as Mixed Model for Repeated Measures. ITT stands for Intent-to-Treat and PP for Per-Protocol. It also includes HR (Hazard Ratio), OR (Odds Ratio), CI (Confidence Interval), SD (Standard Deviation), RCT (Randomized Controlled Trial), PRO (Patient-Reported Outcome) and SoA (Schedule of Activities).

**Terms for safety review.** The same example list expands AE to Adverse Event, SAE to Serious Adverse Event and SUSAR to Suspected Unexpected Serious Adverse Reaction. CTCAE is the Common Terminology Criteria for Adverse Events, MedDRA is the Medical Dictionary for Regulatory Activities, and SOC is System Organ Class. DSMB (Data Safety Monitoring Board), ULN (Upper Limit of Normal) and WOCBP (Women of Childbearing Potential) appear as well.

**A caution.** These entries are examples, and a given protocol's abbreviation list is meant to be specific to that protocol.